**Anatomy of an agent token in self-hosted Claude Managed Agents**

Most claims in an agent token trace back to one `agent_identity` setting on the self-hosted Claude Managed Agents server that signed it. This passage follows them in turn.

**`iss`.** The value is the `https://` URL in `agent_identity.issuer`, which can also come from `CMA_AGENT_IDENTITY__ISSUER`. There is no separate on switch for agent identity: any `agent_identity.*` setting activates the feature. From then on the issuer is required, along with exactly one signing key location among `key_file`, `key_secret` and `kms_key`.

**`iat` and `exp`.** The interval between them is `agent_identity.token_lifetime`, five minutes (`5m`) unless changed. Its ceiling is `15m`. Its floor is one minute above `limits.mcp_call_timeout`, so a timeout of `3m` makes `4m` the shortest lifetime. Once sent, a token remains valid until `exp`.

**`actor_sub` and `actor_iss`.** The token of a tool call carries these while `agent_identity.actor.enabled` is `true`, its default. The first holds the subject of the caller that created the session. The second holds the `issuer_url` of the `auth.issuers` entry (an OpenID Connect issuer that the server accepts for sign-in) through which that caller signed in. They say who started the session, and they are not evidence that this caller approved the tool call. Both are omitted when that issuer entry sets `subject_claim` to a claim other than `sub` or `oid` and leaves `stable_subject` at `false`.

**Who can receive a token.** `agent_identity.direct.audiences` lists the receivers. It has no default and can be set only in the YAML file:

```yaml
agent_identity:
  direct:
    audiences:
      - audience: https://tickets.example.com
        urls:
          - https://mcp.tickets.example.com/tools
```

In each entry, `audience` is a URL and `urls` holds the URL prefixes of that receiver's MCP servers.